After repairing a faulty rubric, the maker of a Claude-powered language-learning chatbot re-scores six rounds of stored outputs. The version that he considered the winner drops to third place, barely distinguishable from where he began.

The hill-climbing guide in the `claude-api` skill, which covers iterating on a Claude app against a fixed eval, treats this result as serious. If re-grading with a fixed grader flips the ranking of variants (the versions tried in each round), or collapses the best variant's lead over baseline to noise, the earlier rounds were tuned to the wrong signal. Either outcome is enough.

The response has two parts. A before/after table shows the old and new grades, and restarting the loop from the baseline, the original starting version, is proposed. Building a seventh round on the former winner would extend work that the broken grader steered.